Does your OAuth token endpoint insist on a client ID or a scope? A self-hosted Claude Managed Agents server that trades an assertion, the signed statement from your callback, for a model gateway token won't include those unless you add them. Its default request has just the assertion and `grant_type`, for example `urn:ietf:params:oauth:grant-type:jwt-bearer`. The additions are `client_id`, `scope`, `params`, and `auth`, and they belong beside `token_url` in the `exchange` block of `supplier: oauth_exchange`.